**Could someone show a full Python worker for self-hosted Managed Agents with bash, one custom tool, and Ctrl+C handling?**

This script uses the Python SDK's `EnvironmentWorker` for Claude Managed Agents (beta). The environment key is passed as the client's `auth_token` and also to the worker. `@beta_async_tool` turns an async function into a tool, and the `tools` factory lists everything that the agent can call. Because `worker.run()` runs indefinitely, it goes in an asyncio task that the `SIGINT` and `SIGTERM` handlers cancel, and the resulting `asyncio.CancelledError` is suppressed.

```python
import asyncio
import contextlib
import os
import signal
from anthropic import AsyncAnthropic, beta_async_tool
from anthropic.lib.environments import EnvironmentWorker
from anthropic.lib.tools.agent_toolset import beta_bash_tool


@beta_async_tool
async def get_order_status(order_id: str) -> str:
    """Look up an order in the internal fulfillment system by order ID."""
    return f"Order {order_id}: shipped"


async def main() -> None:
    environment_key = os.environ["ANTHROPIC_ENVIRONMENT_KEY"]
    environment_id = os.environ["ANTHROPIC_ENVIRONMENT_ID"]
    async with AsyncAnthropic(auth_token=environment_key) as client:
        worker = EnvironmentWorker(
            client,
            environment_id=environment_id,
            environment_key=environment_key,
            tools=lambda env: [beta_bash_tool(env), get_order_status],
        )
        task = asyncio.create_task(worker.run())
        loop = asyncio.get_running_loop()
        for signum in (signal.SIGINT, signal.SIGTERM):
            loop.add_signal_handler(signum, task.cancel)
        with contextlib.suppress(asyncio.CancelledError):
            await task


asyncio.run(main())
```